Last week Kofi's colleague added a new team's workspace to the trace export list without going through Terraform. Today Kofi runs a plan for an unrelated change and sees Terraform proposing to take that workspace off again.

This is expected for the `anthropic_telemetry_destination` resource in the Anthropic Terraform provider. A workspace added to or removed from the destination's list outside Terraform shows in the plan, and the apply undoes that change. Undoing it can start or stop that workspace's export, so applying now could cut off the new team's spans.

If the list is meant to be managed outside Terraform, the resource should tell Terraform to leave the `workspaces` argument alone:

```terraform
lifecycle { ignore_changes = [workspaces] }
```

If Terraform is meant to own the list instead, Kofi adds the workspace to the configuration before applying.